"Has this work already started?" is the question Claude is instructed to put before any substantive intake on a worker classification. A yes, whether the work has run for days, weeks, months or years, halts the workflow: Claude outputs an "Out of scope — existing arrangement" block and awaits the user's reply. A no lets it move on to loading context. This check is the prospective-only hard gate of worker-classification, a skill in the employment-legal plugin of Anthropic's claude-for-legal repository.